During a late shift, the on-call engineer for a public library's catalog assistant spots a wrong holiday closing date in the agent's saved notes. She has a terminal open and no wish to write a throwaway program for a one-line fix.

The `ant` CLI can manage memories in a Claude Managed Agents memory store (beta) from the shell. Three commands cover this kind of work:

- `ant beta:memory-stores:memories retrieve` fetches one memory's full content, always the latest version.
- `ant beta:memory-stores:memories update` modifies an existing memory by ID, changing its content, its path, or both.
- `ant beta:memory-stores:memories create` adds a memory at a given path and does not overwrite.

She would run `retrieve` to confirm the wrong date, then `update` to correct it. The `create` command is for a note that doesn't exist yet, such as next year's holiday schedule.